`SELF_HOSTED_AGENT_PROXY_BLOCK_DANGEROUS_CLOUD_CALLS` is a setting of Claude Code's self-hosted Agent Proxy with which the operator blocks types of cloud calls. When a session makes a call that this setting blocks, the answer is a 403 whose body includes `a call that its operator blocks` or `operator blocks S3 and Cloud Storage copies`. You can respond in two ways: use any alternative that the response body names, or review the types of calls that you block.